**Support reply: "Where do I set search location and fetch size for my agent?"**

Thanks for writing in about your Claude Managed Agents setup. The Console's agent form has allow-list and block-list controls for the web tools, but the two settings you asked about, `user_location` and `max_content_tokens`, are edited in the agent's **Raw** view.

For search location, add `user_location` to the `web_search` entry in the `configs` array of `agent_toolset_20260401`. With a domain allow-list included, the entry looks like this:

```json
{
  "type": "web_search",
  "name": "web_search",
  "enabled": true,
  "allowed_domains": ["docs.example.com", "arxiv.org"],
  "user_location": { "type": "approximate", "country": "US", "timezone": "America/Los_Angeles" }
}
```

The object has `"type": "approximate"` plus at least one of `city`, `region`, `country` or `timezone`. Write the country as a 2-letter uppercase ISO 3166-1 code and the timezone as an IANA name. The setting applies to `web_search` only.

Fetch size goes on the other entry. `max_content_tokens` belongs to `web_fetch` alone and takes a positive integer, for instance `50000`. It caps the fetched text entering context. You mentioned that your agent reads papers as PDFs, so be aware that binary content of that kind is not capped by this value.

Should a domain list in your edit be invalid, the agent update fails with a 400 `invalid_request_error`. The same happens on agent create, and on session create or update requests that supply `tools`. Read the start of the message to find the culprit: `allowed_domains.0: IP addresses are not supported...` names the list, then the position counted from zero.